To save time, two engineers at a language-learning app plan to dismantle Claude's private route to their lesson database in parallel: one wipes credentials while the other handles the admin pages.

Removing an MCP tunnel in Claude Enterprise doesn't allow that overlap. There are four steps in a set order, and each must be finished before the next begins:

1. An Owner (Owner or Primary Owner) goes to **Organization settings > Connectors** (claude.ai/admin-settings/connectors) and removes each custom connector that points at the tunnel domain.
2. The engineers stop the tunnel stack, the software running on their cluster or host, on every install.
3. The Owner revokes the tunnel's tokens and archives the tunnel.
4. The engineers delete the stored credentials on every install.

Wiping credentials therefore comes last. Removal is permanent, so the pair should agree on it before step one.